**A proxy needs a block beside it**

Stopping code in a self-hosted Claude Managed Agents (beta) sandbox from leaking data with its own Developer API key requires controlling its access to the Claude API. Place a proxy outside each sandbox and have it pass along only the API calls of that session. Also shut off all other routes to the API so traffic can't bypass the proxy. A spawn-script version of this design is in `anthropics/claude-quickstarts` under `managed-agents/self-hosted-sandboxes/openshell`, the NVIDIA OpenShell sandbox example.